**Q: Just confirming: with the Zoom Mail REST API, I build a raw RFC 2822 message and base64 encode it, rather than posting subject and body as separate JSON fields?**

Yes. The Zoom plugin's Zoom Mail reference, in the anthropics/knowledge-work-plugins repository, states that emails handled through the Zoom Mail REST API must be RFC 2822 compliant and base64 encoded. Its example assembles the headers and body into one string, then encodes it:

```javascript
function generateEmailMessage(from, to, subject, body) {
  const message = `From: ${from}\nTo: ${to}\nSubject: ${subject}\n\n${body}`;
  return btoa(message);  // Base64 encode
}
```

The encoded result goes in the `raw` field of the JSON body, both when sending through `/emails/mailboxes/{email}/messages/send` and when creating a draft through `/emails/mailboxes/{email}/drafts`.